**Q: I believe the single agent loop kit's test suite runs without an API key. Can you confirm, and what's the command?**

Confirmed: the tests in the single agent loop kit (GitHub repository anthropics/single-agent-loop-kit) need no API key. Run them with:

```bash
python3 -m unittest discover tests
```

They cover three things. The first is the kit's scripts. The second is the reference loop, the small single agent loop in `reference_loop/loop.py`. The third is an offline run of both versions of the support-desk example, which the kit ships in a before form (`app/`) and an after form (`single_loop/`).